**Q: I thought a Claude Code Stop hook had to print JSON to explain a block. Can a plain shell script do it more simply?**

It can: write the explanation to stderr and exit with code 2. For `Stop` and `SubagentStop` hooks, blocking by exit code 2 is routed the same way as the `reason` field in a `{"decision": "block", "reason": "..."}` response. Claude gets the stderr message as the explanation for why it should continue.

```bash
#!/bin/bash
if ! npm test >/dev/null 2>&1; then
  echo "The tests still fail. Fix them before you stop." >&2
  exit 2
fi
exit 0
```

Note the `>&2` redirect, since stderr is the stream that carries the message. In a real hook, also check the `stop_hook_active` input so that you don't block on a condition that never resolves.